**Comparison: emergency addresses and emergency service locations in Zoom Phone**

Zoom Phone treats emergency addresses and emergency service locations as two separate endpoint groups, and each has its own granular OAuth scopes. The granular scopes reference in the oauth skill of the Zoom plugin for Claude (anthropics/knowledge-work-plugins) lists them as follows. Every scope in the table is completed with either `:admin` or `:master`.

| Operation | Emergency Addresses | Emergency Service Locations |
|---|---|---|
| List all | `phone:read:list_emergency_addresses` | `phone:read:list_emergency_locations` |
| Get details | `phone:read:emergency_address` | `phone:read:emergency_location` |
| Add one | `phone:write:emergency_address` | `phone:write:emergency_location` |
| Update | `phone:update:emergency_address` | `phone:update:emergency_location` |
| Delete | `phone:delete:emergency_address` | `phone:delete:emergency_location` |
| Batch add | not listed | `phone:write:batch_emergency_locations` |

The two groups line up for five operations. Both split reading into a plural `list_` scope for the list endpoint and a singular scope for the details endpoint. Although the endpoints speak of "emergency service locations", the resource name inside the scope is `emergency_location`, without the word "service".

One row has no counterpart. Emergency Service Locations includes a "Batch add emergency service locations" endpoint, and it requires a scope of its own: `phone:write:batch_emergency_locations:admin` or `phone:write:batch_emergency_locations:master`. That scope is distinct from `phone:write:emergency_location`, which is the one for "Add an emergency service location", the endpoint that adds a single location. An app that calls both endpoints at the `:admin` level therefore lists two write scopes for locations, `phone:write:emergency_location:admin` and `phone:write:batch_emergency_locations:admin`, while adding an address needs `phone:write:emergency_address:admin`.